Porting Claude API error handling between Python and TypeScript leaves the status class names unchanged, although Python finds them in the `anthropic` package and TypeScript finds them on `Anthropic`. For 529 the class is `OverloadedError`, and for 504 it is `GatewayTimeoutError`. A 429 maps to `RateLimitError`, 422 to `UnprocessableEntityError`, 413 to `ContentTooLargeError`, and 409 to `ConflictError`. A 404 maps to `NotFoundError`, 403 to `PermissionDeniedError`, 401 to `AuthenticationError`, and 400 to `BadRequestError`. One class covers all 5xx statuses, including 500, 504, and 529: `InternalServerError`.